**New to this. What goes in a `deployments/<name>.md` file for a scheduled Claude Managed Agents agent, and where does the opening message live?**

The file, which you sync with `ant apply`, has two parts. Its frontmatter holds `schedule`, `async_tools` and the rest of the deployment's create body. The agent and environment are named by file path, except that a reused environment is named by its existing `env_...` ID in `environment_id`. The Markdown body becomes the kickoff, the event that starts the run, and is sent as a `user.message`.

An Outcome kickoff is written differently: put `initial_events` in the frontmatter and leave the Markdown body empty. Use one form or the other, never `initial_events` and a body together.